**Missing videos after joining a Zoom Video SDK web session late**

Someone who joins a session already under way will not see the existing participants' videos unless the app renders them itself, because the Zoom Video SDK for Web doesn't do so automatically in this case. The fix is a manual pass over all users, taken from `client.getAllUser()`, that attaches their video. According to the partner-built Zoom plugin's Video SDK Web reference, that pass should avoid `renderVideo()` and call `attachVideo()`.